# Design Note: A Panel Showing an Agent's Tools and MCP Servers

**Goal.** An internal dashboard should display, for one Managed Agents agent at a time, which MCP servers and tools the agent is configured with.

**Data source.** The panel calls Get Agent, a beta endpoint of the Claude API that looks up a single agent by ID with `GET /v1/agents/{agent_id}`. The panel always knows the ID of the agent on screen, so one request is enough. The reply is a `BetaManagedAgentsAgent` object, and the parser can confirm it by checking for `"type": "agent"`.

**MCP servers.** MCP (Model Context Protocol) servers are listed in the `mcp_servers` array. The example response has one entry:

```json
{"name": "example-mcp", "type": "url", "url": "https://example-server.modelcontextprotocol.io/sse"}
```

The panel renders one row per entry, with columns for `name`, `type` and `url`.

**Tools.** The `tools` array in the example holds a toolset rather than individually named tools:

```json
{
  "configs": [],
  "default_config": {
    "enabled": true,
    "permission_policy": {"type": "always_ask"}
  },
  "type": "agent_toolset_20260401"
}
```

For each such entry, the panel shows the toolset type (`agent_toolset_20260401`), the `default_config.enabled` flag and the value at `default_config.permission_policy.type`, here `always_ask`. The policy is an object with a `type` field, so the parser descends one level to read it. The `configs` array is empty in this example, so the layout has to handle having nothing to list there.

**Null handling.** The example returns `null` for `archived_at` and `multiagent`, so the panel's header accepts null for both fields and leaves those cells blank.